**`codeModeWithSandboxEnabled` in Claude Desktop on 3P**

`codeModeWithSandboxEnabled` is a boolean key in Claude Desktop on 3P, available since version 19.39161.0 and not available in the Admin Console. It lets people turn on Code Mode, an experimental feature, in Code sessions that use the sandbox. Claude's scripts then run outside the sandbox. That carries a risk: if a web page or file misleads Claude, a script could act with the user's full access and could reach hosts outside `allowedEgressHosts`.